**Q: We heard Standard and Premium seats are going away on Claude Enterprise. What replaces them, and is there a button I have to press?**

You don't have to press anything. Anthropic is retiring both the Standard and Premium seat types for Claude Enterprise and replacing them with one seat type, the Claude Enterprise seat, whose usage is billed at API sticker price. Anthropic performs the migration manually, and seats flip from Standard or Premium to Claude Enterprise without any admin action to trigger it. Some admin work is still recommended around the change: review spend limits before the migration, then check SCIM group mappings and seat counts after the flip.